`remoteControlAtStartup` set to `true` by an administrator affects Claude Code terminal sessions differently depending on how it is delivered. The key controls auto-connect to Remote Control, which links local sessions to claude.ai/code and the Claude app.

- **MDM policy or managed settings file that Claude Code applies**: auto-connect turns on, including for developers who picked `off` in `/config`.
- **Server-managed settings only**: developers who picked `off` stay off, and those who picked neither `on` nor `off` are asked before auto-connect is enabled. This behavior requires Claude Code v2.1.339 or later.

A `false` in a repository's project or local settings still overrides a managed `true`.